**Q: Flask routes by URL, but every MCP request hits `/mcp`. How do I send each method to its own function?**

Dispatch manually on the `Mcp-Method` header, which mirrors the JSON-RPC `method` field. SEP-2243, the MCP proposal created 2026-02-04 for the Streamable HTTP transport, shows this Python pattern for Flask:

```python
@app.route('/mcp', methods=['POST'])
def mcp_handler():
    method = request.headers.get('Mcp-Method')
    if method == 'tools/call':
        return handle_tools_call(request)
    elif method == 'resources/read':
        return handle_resources_read(request)
    # ... etc
```

One POST handler reads the header and branches to the matching function. The snippet covers dispatch only: a server that processes the body must still validate that headers match it. SEP-2243 is Final and historical, and the current MCP specification is authoritative.